**Asking why a chaos experiment failed**

When a chaos experiment fails, a user can ask Claude for the reason. The Claude marketplace listing for the Steadybit connector says the answer rests on the actual run data rather than on guesswork. The material available through that connector includes execution logs, the metrics captured while the run was in progress, and a step-by-step view of earlier executions. Service risk reports and reliability advice can be retrieved from Steadybit as well.